The AgentMail connector gives an agent in Claude five message tools. New mail goes out with `send_message`, an answer to an existing email uses `reply_to_message`, and passing an email on to someone else uses `forward_message`. The agent can see its messages with `list_messages` and change one with `update_message`. These match the connector's message capability: send, reply, forward, list and update.